A product manager for a meal-kit company's order assistant wants to see what makes up today's Claude spending. The developer opens AWS Cost Explorer and finds one rolled-up figure.

For Claude Platform on AWS, the detailed view is in the Claude Console, which provides a real-time cost breakdown and is accessed through the AWS Console. AWS Cost Explorer shows aggregated Claude Consumption Units (CCUs), the marketplace invoicing unit priced at $0.01 USD each. Cost Explorer answers how many units were used in total, and the Claude Console answers the manager's question about what makes up that total.

The company's sister brand runs a similar assistant on Claude in Microsoft Foundry. Its developers look in Azure Cost Management, which shows aggregated CCUs. Dividing an aggregated CCU figure by 100 gives the pre-tax amount in USD on either cloud.